An admin trying shared team spending for the first time on a Claude Enterprise plan does well to begin with one team that has a clear owner. That team needs to be set up as a group under Organization settings > Groups, and the group needs a monthly spend limit, because the shared amount is layered over that limit. With both in place, the admin can add a pooled group budget, which is in beta.